**Q: I've read through the task tools in the ClickUp plugin for Claude. I assume spaces and lists are left out, so there's nothing for those?**

They are covered. The ClickUp plugin in the Claude marketplace provides three tools for ClickUp spaces and lists: `searchSpaces`, `getListInfo` and `updateListInfo`. Spaces get one tool, `searchSpaces`, which searches them. Lists get two, with `getListInfo` retrieving information about a list and `updateListInfo` changing that information. These three are part of the plugin's 13 listed tools, and the remaining ten concern tasks, comments, time entries and documents.